**The success response from a Claude Tag authorization server**

The success response is how an OAuth 2.0 authorization server connected to Claude Tag grants access after accepting Claude's identity token. It has status `200` and a JSON body with these fields:

* `access_token`: the token Claude uses to call your APIs.
* `token_type`: `Bearer`, compared without regard to case. This field may be left out.
* `expires_in`: the token's lifetime, given in seconds.